**Q: A colleague told me a team can skip stages of Claude Cowork adoption, and that Anthropic's own lawyers did. True?**

That is true. Anthropic's guide "How teams at Anthropic use Claude Cowork" describes adoption as a ladder of five levels, and it names the legal team as the company's clearest example of skipping rungs on that ladder.

The guide ties the shortcut to a specific condition: the team's process was already written down in memos and frameworks. Because that material existed, the legal team reached a department plugin in a single afternoon.